Rosa maintains the booking system for a chain of climbing gyms, and all of it is written in PHP. She wants Claude to draft replies to customer questions, and her first idea is to assemble the HTTP requests to Anthropic's servers by hand inside her own helper class.

The Anthropic SDK for PHP covers that need. It is a library that gives PHP applications access to the Claude API, so Rosa can call Claude from the language her system already uses. She adds it with Composer:

```sh
composer require "anthropic-ai/sdk:^1.25.0"
```

After that, she creates an `Anthropic\Client` with her API key and sends messages through `$client->messages->create()`. Her servers need PHP 8.1.0 or later, and the project needs a PSR-18 HTTP client such as Guzzle.